A solar installer gives customers of its quoting agent one account credit whenever a request is declined. One customer received two credits for a single request. The agent runs on Claude Managed Agents and uses async tools.

The handler issued a credit each time a `session.status_idle` event showed a refusal. That event is the right place to look: a refusal ends the turn, the session goes idle, and the turn counts as refused when `stop_reason.type` or `stop_details.type` is `refusal`. With async tools, though, later idle events can repeat a refusal, so a second event carrying one isn't necessarily a new decline.

The installer's code should record in its own database that the customer's request has been credited and skip the credit on a repeat. The "Script and thread rules for async tools" page gives the rules for these repeats.